Before a planning meeting, a head of research operations lists her scientists' three loudest complaints: retyping numbers from reports, waiting on reviews of lab records, and depending on someone technical to pull answers out of the database. She asks whether any vendor has addressed all three.

Benchling, the R&D platform for biotech, launched three AI assistants powered by Claude, each aimed at a pain point in scientific research. Anthropic's case study on the company names them. Data Entry Assistant turns unstructured data from study reports or instrument files into structured, searchable records. Notebook Check performs the initial review of scientific documentation, identifying errors and missing data before human reviewers see it. SQL Assistant lets scientists generate database queries and dashboards using plain English. Benchling accesses Claude through Amazon Bedrock.